**Is there anything in the Zoom plugin that shows how to hook live Zoom audio and transcripts up to AI services?**

Yes. The partner-built Zoom plugin in the GitHub repository anthropics/knowledge-work-plugins has an RTMS skill, and its example file `partner-built/zoom-plugin/skills/rtms/examples/ai-integration.md` covers this. The file gives patterns for integrating Zoom RTMS, used through the `@zoom/rtms` SDK to receive audio and transcript data, with AI services for transcription, analysis and meeting assistants. It includes transcription examples for Deepgram, AssemblyAI and a local Whisper model, plus a meeting summarization example built on OpenAI. The patterns are not limited to ordinary meetings: they work with meetings, webinars and Video SDK sessions.